# How to see which files a Bash command changed in Claude Code

When Claude Code's Bash tool runs a command that modifies files in a Git repository, a `PostToolUse` hook can receive a record of those changes in `tool_response.bashEditDiff`. The feature is in public beta and needs Claude Code v2.1.269 or later.

**1. Make sure that recording is on.** Turning it on with the `bashEditDiffEnabled` setting records changes in every permission mode. Otherwise, Claude Code records them only in auto mode and `bypassPermissions` mode, and there only when Claude Code directs Claude to edit files through Bash. A value of `false` stops recording.

**2. Know what is covered.** The record spans changes under the repository during the command's run. It omits files that Git ignores and files in submodules. Background commands and read-only commands come with no diff.

**3. Read the paths.** A command hook gets its JSON on stdin, so this script prints one changed path per line:

```bash
#!/bin/bash
jq -r '.tool_response.bashEditDiff.changedFiles[]?'
```

`changedFiles` contains absolute paths, 200 at most. It is present whenever `files` holds a diff or `moreFiles` is greater than zero.

**4. Show diffs where they exist.** The `files` array carries diffs for display, for up to 5 files. Each entry has `filePath` and `hunks`, with `created` or `deleted` set to `true` if the command added or removed that file. `moreFiles` counts the changed files that have no diff in `files`.

**5. Treat the output as a review aid.** The list is best effort. Claude Code may overlook a change, include a file that another process altered concurrently, or stop at its size limits, and the field shape may change. It suits finding what to review and does not suit enforcing a policy.